Content endpoints and directory endpoints are two families within the Compliance API. The content family handles chats, files, projects, project attachments, and sessions, and it serves Claude Enterprise data only. The directory family handles organizations, users, roles, and groups. When the key covers the parent organization, which is the top-level container of a Claude Enterprise tenant, directory results come from every linked organization, whether it is a claude.ai organization or a Claude Console organization.